**Error codes of List Message Batches**

`claude_code_key_creator_not_member` and `organization_on_hold` are the two specific error codes listed for the Claude API's List Message Batches endpoint (`GET /v1/messages/batches`, beta reference). Each arrives with HTTP status 400. The code is the value of `error.details.error_code` in the response body. The general HTTP errors that any method of the API can return are possible here as well.